An uploaded file attached to a Claude Managed Agents deployment is mounted in the container at `/mnt/session/uploads/<file_id>` by default, where `<file_id>` stands for the ID of that previously uploaded file. In the Anthropic Terraform provider, both values can be read through the `anthropic_beta_deployments` data source: the location is `mount_path` and the identifier is `file_id`, each a read-only string under `items.resources.file`.